**Q: What can Legora actually do? Short version, please.**

Four things, according to the "What you can do" part of Legora's Claude Marketplace listing: legal research, contract review, due diligence and drafting. Legal research searches regulatory sources and case law. Contract review identifies deviations from standard terms. Due diligence reviews transaction documents at volume. Drafting generates first drafts of agreements and memos. Legora is a legal work platform powered by Claude, and these four capabilities are stated as the provider describes them, since providers on the Claude Marketplace are responsible for their product descriptions.